# How to report the cost of reopening a stale Claude Code conversation

A `SessionStart` hook, which Claude Code runs as a session starts or resumes, can tell you what reopening an old conversation costs before the first request is sent. This needs Claude Code v2.1.251 or later.

**Step 1: Choose the matchers.** The `SessionStart` matcher reflects how the session was initiated. Two of its five values matter here:

- `resume` covers `--resume`, `--continue`, and `/resume`.
- `fork` covers a new session forked from an existing one. That means `--fork-session` combined with `--resume` or `--continue`, the `/fork` background copy, `/branch`, or a conversation you move to the background.

The remaining values are `startup` for a new session, `clear` for `/clear`, and `compact` for auto or manual compaction. The cost fields don't accompany those.

**Step 2: Confirm the fields arrived.** When `source` is `"resume"` or `"fork"` and Claude has responded at least once in the transcript, the hook input adds `seconds_since_last_response`, `context_tokens`, `prompt_cache_likely_expired`, and `estimated_cache_write_usd`. A resumed transcript with no response from Claude lacks them, so have the hook exit quietly in that case.

**Step 3: Decide whether to warn.** Check `prompt_cache_likely_expired`. Either of two conditions makes it `true`: the last response is older than the session's prompt cache lifetime, or a later compaction replaced the cached conversation.

**Step 4: Quote the estimate.** Read `estimated_cache_write_usd`, the estimated US dollar cost of writing `context_tokens` to the prompt cache on the session's model. Word the warning so it's clear that the figure excludes the response.

**Step 5: Deliver it.** Return the text in the hook's JSON output, for example in a `systemMessage`.